**Where Claude Desktop reads `enforceConsoleSignInOrgList`**

`enforceConsoleSignInOrgList`, the key that has Claude Desktop 5.11492.0 or later refuse unlisted Claude Console organizations, is read from one place: the managed profile that also holds `forceLoginOrgUUID`, the list of allowed organization IDs. The app doesn't take the key from the admin console or from a bootstrap server. On Windows the registry value type matters too. A key stored with a type that the app skips counts as unset, and the app then doesn't enforce the list.